**Q: My prompt works fine on the couple of examples I tried by hand. What would Anthropic's Evaluation tool give me beyond that?**

It offers two key benefits for prompts. The first is identifying edge cases, the inputs where your prompt might falter. The second is ensuring consistent performance across different test inputs. A prompt that handles two hand-picked examples has not yet been checked on either count, so the tool helps you find problematic cases and confirm that results are reliable across a set of test cases.

These two benefits are the ones named in the evaluation output of the Claude Cookbook's Retrieval Augmented Generation guide, published July 2, 2024, so they describe the Evaluation tool as of that date.